Claude has to work out when a given function is the right one to call, and a few sentences of plain text in the tool specification are crucial to that. For a tool in the Claude API, cover three things in about 3-4 sentences: the job the tool performs, the circumstances in which Claude should reach for it, and the type of data that comes back. This text belongs in the tool's `description`.